Every January a retired bus driver tells himself he should write down the things he still wants to do in life, and every January the note stays blank. He has a free quarter of an hour, no files to work from and no interest in installing software.

The Claude Academy use case "Build a custom bucket list" was made for someone in his position. It is a personal-use example, done in Claude, that takes about 15 minutes. He describes the goal system he imagines, and Claude turns that description into a working interactive tool that he can click through. No uploads are required and no external tools are involved, so his written description is the only material he has to bring to the conversation.